`betafallback.BetaFallbackState` holds the per-conversation state for client-side refusal fallback in the Claude Go SDK, the mechanism that hands a request declined by Claude Fable 5.2 (`claude-fable-5-2`) to a fallback model. It is one of two parts from `lib/betafallback`, the other being the middleware itself.

```go
// middleware
option.WithMiddleware(betafallback.BetaRefusalFallbackMiddleware(...))

// per-conversation state
betafallback.WithBetaFallbackState(&betafallback.BetaFallbackState{})
```

If the client uses a `bedrock.With...` or `vertex.With...` option, `anthropic.NewClient` must receive the middleware before that option. Placed after it, or set on a single call, the middleware silently does nothing.